**Our buckets are named like `Acme.Claude.Data`. Will that pass the EFS Terraform's checks?**

It won't. The Enterprise Frontier Safeguards (EFS) Terraform file for Amazon S3 accepts a `bucket_name` of 3 to 63 characters, made only of lower-case letters, digits and hyphens, with a letter or digit at each end. `acme-claude-data` passes; capitals and dots fail.

The other string inputs are validated too. `organization_id` allows 1 to 128 lower-case letters, digits, `.`, `_` and `-`, and also has to begin and end with a letter or digit. `user_profile_id` is either empty or `uprof_` plus 1 to 58 letters, digits and `_`. `region` has to be an AWS region name, for example `us-east-1`.